**Q: How does Genspark use Claude in its multi-agent setup, and how fast did it grow?**

Genspark, an AI-powered search engine, built a multi-agent task automation system with Claude as the master coordinator of eight specialized AI models. Anthropic's article "Building AI agents for startups," published November 3, 2025, reported that Genspark reached $36M ARR (annual recurring revenue) within 45 days of launching its Super Agent platform and served over five million users with dynamic workflows that adapt to the complexity of a query. Anthropic also said Genspark's AI slides feature turned five minutes of automated research into results equivalent to three hours of manual effort.